A quoting bot for rooftop solar installers has a spending guard. Once a conversation crosses a threshold, the guard strips the second-opinion feature from the very next request. Now and then that request comes back as a 400, and the logs show that the previous response had stopped partway through a turn.

The bot uses the Claude API advisor tool (beta `advisor-tool-2026-03-01`), which lets the request's model consult another model. While an advisor call is pending, a request that lacks the tool returns a 400. Pending covers two states: after `pause_turn`, and `tool_use` in the same turn. Each continuation request therefore needs the advisor tool in `tools`.

Waiting for the turn to finish fixes only this error. Removal also invalidates thinking blocks already in the history, which can cause a separate 400 where the history-editing check is enforced. The guard should drop the advisor when a new conversation starts.